Frustrated by a failing sign-in, a logistics analyst keeps retrying his remote session in Claude Desktop. The card is "Claude's SSH sign-in helper isn't working on this computer", and the `What failed:` line under **View details** says `ssh seems unable to start it, though Claude can`.

He should stop retrying. With this cause, each try can send the host empty passwords, and those can count toward an account lockout.

The helper is the program that shows the OpenSSH client's prompts. His administrator needs to change the application control policy so that `ssh` is allowed to start it. On macOS and Linux the program to allow is `claude-ssh-askpass`; on Windows it is the program shown on the `Not working:` line of the details. The analyst waits until that change is in place.